**Q: `claude-cli-version` defaults to `latest`, so leaving it alone must be the recommended setup for `validate-plugins`?**

It isn't. The README for the `validate-plugins` action in anthropics/claude-plugins-community states that "Consumers MUST pin a version" for the `claude-cli-version` input and let renovate or dependabot bump it. The value `latest` is the default, but it is the fallback only. The action installs the `@anthropic-ai/claude-code` package fresh on every run and relies on `claude plugin validate` as its canonical correctness check, and `claude-cli-version` is the input for the CLI version. Set an explicit version in your workflow and have renovate or dependabot handle the updates.